Claude Code Action, hosted on GitHub as anthropics/claude-code-action, is a repository maintained by Anthropic. The statement of who maintains it appears in the repository's security policy, the file SECURITY.md, under the heading "Reporting Security Issues". The action itself is a general-purpose Claude Code action for GitHub pull requests and issues, able to answer questions and implement code changes.